**Multiple clusters, Argo CD, and OAuth through an MCP tunnel**

If your MCP tunnel stack for Claude Enterprise runs in several places, updating one of them is not enough to route OAuth calls to your identity provider. Every cluster or host running the stack needs the same procedure, ending with the edits being applied to the stack while it runs. Teams that deploy with Argo CD must disable automated sync while they do this work. These rules govern adding the authorization server route, the tunnel route through which Claude reaches the OAuth authorization server.